The IT administrator of a small publishing house has written the URL and the body for a request that adds editors to the company's Claude organization, but is unsure where the secret key goes. For the Claude API's Create Invite endpoint (POST `/v1/organizations/invites`), the key travels as a bearer token, meaning it follows the word `Bearer` in the `Authorization` header:

```bash
curl https://api.anthropic.com/v1/organizations/invites \
    -H 'Content-Type: application/json' \
    -H 'anthropic-version: 2026-10-21' \
    -H "Authorization: Bearer $ANTHROPIC_API_KEY" \
    -d '{"email": "editor@example.com", "role": "user"}'
```

Here the shell fills in the key from the environment variable `ANTHROPIC_API_KEY`. Some invites need more from the key. In a Claude Enterprise organization, inviting with the `managed` role requires the `write:rbac_groups` scope in addition to `write:members`, and a non-empty `rbac_group_ids` array also requires the key to carry `write:rbac_groups`.